**`no_minor_upgrades` and `no_upgrades` for a sandbox migration**

`no_minor_upgrades` and `no_upgrades` are the Google Kubernetes Engine (GKE) maintenance exclusions that hold automatic upgrades while self-hosted Claude Managed Agents sandboxes move from the Agent Sandbox `v1alpha1` API to `v1beta1`. `no_minor_upgrades` fits GKE 1.35 or a 1.36 patch from 1.36.3-gke.1767000. `no_upgrades` fits an earlier 1.36 patch or 1.37, and GKE limits its length. Whichever exclusion you configure, finish the move before it ends.